**Sentry autofix quickstart: why does the server only listen on localhost?**

Because one of its routes has no authentication. In the Sentry autofix quickstart for Claude Managed Agents, the host server answers `GET /` with a list of the fixes that the process has started, including the agent's summary of each one. With no auth on that route, anyone who could reach it could read those summaries, so the server binds the loopback address by default.

The README's advice for deployment follows from this: expose only `/webhooks/sentry` through your tunnel or proxy, and leave `HOST` on `127.0.0.1` unless you put auth in front of the other routes.